**I've been hunting for an update call on `client.beta.skills` in the Anthropic Python SDK. What can I actually do there, and how do I list or remove skills?**

Update isn't among the methods listed directly on the beta `client.beta.skills` resource. There are four of them: create, retrieve, list and delete.

For listing, `client.beta.skills.list(**params)` issues GET /v1/skills and returns a `SyncPageCursor[BetaSkill]`. For removal, `client.beta.skills.delete(skill_id)` issues DELETE /v1/skills/{skill_id}. Note that the delete result has its own type, `BetaDeletedSkill`, and is not a `BetaSkill`.

```python
page = client.beta.skills.list()               # SyncPageCursor[BetaSkill]
deleted = client.beta.skills.delete(skill_id)  # BetaDeletedSkill
```